**Starting a memory import on Claude's legacy memory experience**

The memory import flow on Claude's legacy memory experience (the older version of memory from chats) has two entry points. One is in settings: go to Settings > Your Claude, or Settings > Capabilities in the older Settings layout, find the Memory section and select "Import." The other is on the home screen, where the "Import memory to Claude" card has a "Get started" button. Imports are experimental, work on the web and Claude Desktop, and aren't currently offered to Enterprise plans on legacy memory.